The middleware chain of the Anthropic SDK links request-intercepting functions so that each one receives two things: the outgoing request and a next handler. For most functions in the chain, the next handler is the middleware that follows. For the last function, it is the step that sends the request with the HTTP client. With middleware A followed by middleware B, a request leaves the SDK and visits A, then B, then the HTTP client. The response retraces the path through B and then A before it reaches the SDK.